A freelance consultant, Leila, is handing a client's Claude setup over to their new administrator. The client is on Google Cloud (Anthropic managed), and the administrator asks for a ready command that shows whether Anthropic is waiting for an answer from them.

Leila gives him the call for List Review Notices, the beta endpoint that returns Anthropic's compliance review notices, newest first by default:

```bash
curl https://claude.googleapis.com/v1/projects/$ANTHROPIC_GOOGLE_CLOUD_PROJECT/locations/global/claudeOrganization/invoke/v1/compliance/review/notices \
    -H 'anthropic-version: 2026-10-21' \
    -H "Authorization: Bearer $(gcloud auth application-default print-access-token)"
```

It takes one variable, `ANTHROPIC_GOOGLE_CLOUD_PROJECT`, and two headers: the API version and a bearer token from gcloud. Each returned notice has a `message` and a `respond_by` time, which is null when there is no deadline. Leila adds a warning: missing `respond_by` changes nothing on a case, and the time to respond to a case can end before it.